The head of a hospital group's digital team sees his adoption numbers move in late November and has to tell the board whether staff habits changed. He asks which figures might have shifted for a purely technical reason.

Anthropic addressed this when it announced a session-counting change in the Claude Enterprise Analytics API on Nov 20, 2026. The change concerns when a chat in Chat and Cowork unified counts as a session. According to Anthropic, session and message counts can rise or fall, the chat count in user activity can rise, and other counts can change.

Movement in either direction for sessions and messages can therefore come from the counting rule. To see which of his figures are affected, he should follow Anthropic's direction and check the release note for each field that changes.